Data analyst Mei asks Claude to send a huge block of text through a shell command. Claude stores the text in a variable and references it in the command, and the command is denied before it runs.

Claude Code 2.1.327 (November 17, 2026) introduced this behavior. It changed Bash commands whose variables expand to very long text to be denied, with a message that says to use shorter values or a file. The length that matters is the text after the variables expand, so a command that looks short can still be denied.

Mei has the two options the message names. She can have Claude use shorter values, or she can ask it to write the large text to a file and have the Bash command work from that file.